**Questions about the webinar "How to Roadmap with Decisions Rather Than Dates"**

*A coworker mentioned a talk on claude.com about roadmapping without dates. Who gives it, and is it Anthropic's official advice?*

The talk is "How to Roadmap with Decisions Rather Than Dates," an on-demand webinar on claude.com. Its featured speaker is Will Larson, CTO at Imprint. It does not represent Anthropic's position. The session belongs to the Guest Lecture: Leadership in Engineering series, and it carries the note "Views expressed are the speakers' own, not Anthropic's." The arguments about roadmaps should therefore be attributed to Larson.

*I've managed engineers for years, and the job has always been dates and priorities. Does Will Larson's webinar on claude.com really say AI changes that?*

Yes, although the claim is measured. The description of "How to Roadmap with Decisions Rather Than Dates" grants your starting point: many of the "best practices" of engineering leadership were built around managing dates, timelines and priorities. It then argues that as AI harnesses have improved over the past two years, it is "increasingly possible to lead in a new way," which means running a roadmap constrained by decisions rather than dates. The session discusses how to move toward operating as a decision-constrained engineering organization, so it treats the change as a transition that leaders work toward.

*Small teams, lots of handoffs. Does Larson's decisions-over-dates roadmap webinar cover it?*

It does. One of the learning topics listed for Will Larson's on-demand webinar "How to Roadmap with Decisions Rather Than Dates" is "How to empower small teams by reducing handoffs with AI discovery." In that topic the goal is empowered small teams, the route is fewer handoffs, and the tool is AI discovery. It is the first of four listed topics, ahead of approval gates, open decisions and escalation.

*I'm new to managing, and I assumed that once AI is involved you'd want extra cross-functional sign-offs. Is that what "How to Roadmap with Decisions Rather Than Dates" teaches?*

No, the webinar goes in the opposite direction. Will Larson's session covers minimizing cross-functional approval gates, meaning the sign-offs that one team needs from another function. The stated method is clear automatable interfaces. The listed example is "Linear issues being resolved automatically by an internal harness," where an issue filed in Linear is handled by the harness automatically. Note the verb: the topic is about minimizing those gates, and it does not promise to remove every one.

*If decisions are what constrain the roadmap, how does Will Larson's webinar deal with the open ones? And what happens when the techniques fall short?*

"How to Roadmap with Decisions Rather Than Dates" addresses both halves of that. For open decisions, it covers eliminating most of them through rapid prototyping and feature flagging. The word "most" matters, because some decisions remain. For what is left, Larson's webinar covers escalating quickly where its other tools don't suffice. Those tools are AI discovery for reducing handoffs, clear automatable interfaces for minimizing approval gates, and rapid prototyping with feature flagging. Quick escalation is the fallback when they are not enough.